**How high can I push `max_tokens` for batch moderation with Claude? Where's the ceiling listed?**

The ceiling depends on the model you chose. Anthropic's documentation gives the maximum number of tokens each model can output in its "All models" table, so look up your model there. In batch content moderation, one Claude API call assesses many messages and the JSON reply lists every message with a violation, along with its categories and an explanation. You might need to raise `max_tokens` so that these longer responses fit. For a reference point, Anthropic's Python batch example calls `claude-haiku-4-5-20251001` with `max_tokens=2048`, a limit that was increased to handle batches.